`caching` is an optional field on the Claude API advisor tool definition (beta). It provides cache control for the prompt of the advisor, the higher-intelligence model that the executor model consults for planning. The value has the same shape as a cache breakpoint. Its `ttl` (time to live) is `"5m"` or `"1h"`, and the default is `"5m"`.

```json
{
  "type": "advisor_20260301",
  "name": "advisor",
  "model": "claude-opus-5-6",
  "caching": {"type": "ephemeral", "ttl": "5m"}
}
```